A sales enablement specialist is writing an onboarding guide for new hires. She wants a reference card with the exact tool names of the buyer intelligence plugin her team uses in Claude, especially the ones whose names mention outreach, logs, workflows and analytics.

Her team's plugin is the Common Room connector for Claude. Among the 14 tools in its Claude marketplace listing are these seven:

```
commonroom_list_action_destinations
commonroom_get_message_drafts
commonroom_enroll_in_sequence
commonroom_push_contacts
commonroom_list_action_logs
commonroom_list_workflows
commonroom_query_analytics
```

Each carries the `commonroom_` prefix. Three begin with `commonroom_list_`: action destinations, action logs and workflows. The other four use different verbs, namely get for message drafts, enroll for a sequence, push for contacts and query for analytics. She can copy the seven names onto the card exactly as written, noting that they are half of the connector's listed tools.